# Following one prompt from a Messages API request to your observability platform

Suppose an application sends the Claude API a system prompt, a question and an image, and an OpenTelemetry destination (the place where the API delivers its spans) is set to Full content. This mode carries everything in Metadata only and adds model prompts and responses, which lets you read a conversation, work out why a run failed or was slow, or turn real traces into evals.

**Stage 1: is content allowed out?** If the organization has a HIPAA or FERPA data-handling restriction with Anthropic, the text stops here. The destination exports metadata alone despite its mode, minus three items: `user.id`, the `custom_id` of batch requests, and refusal categories. Spans from the Anthropic SDK fall outside the restriction.

**Stage 2: where the text lands.** Without a restriction, the API's `anthropic.messages.create` server span splits the exchange across three attributes.

| Part | Attribute |
|---|---|
| System prompt | `gen_ai.system_instructions` |
| Messages in the request | `gen_ai.input.messages` |
| Response | `gen_ai.output.messages` |

The image is represented only by its type, and a document would be treated the same way.

**Stage 3: in transit.** Zero data retention is compatible with this export. For a Messages API request, the exported content lives only in the API's memory until delivery. The same reasoning doesn't extend to Claude Managed Agents, which isn't eligible for zero data retention and keeps its existing retention when OpenTelemetry is used.

**Stage 4: at rest.** After delivery, the observability platform's own access and retention settings apply, so they need to meet the organization's requirements.